**Why does a lockfile entry carry `hash`, `version` and `stamp`? Three fields for "did it change" feels redundant.**

They serve two separate checks. `ant apply` (CLI 1.30.0 or later), which syncs Claude API resources from files, uses `claude-lock.json` to look for change on both sides.

On your side, `hash` is a fingerprint of what the command last sent, and it lets a later run detect that you edited the file.

Edits made outside the files are found differently, and the method depends on the resource kind. For agents and skills, the recorded version is compared with the resource's current one. For everything else, meaning environments, memory stores, deployments and vaults, the comparison uses the `updated_at` timestamp recorded in `stamp`.